**If the connection dies halfway through a streamed reply in the Claude Agent SDK, how do I know the message is over?**

Watch for `message_stop`. With partial message streaming enabled (`include_partial_messages=True` in Python, `includePartialMessages: true` in TypeScript), the Agent SDK yields raw Claude API stream events. When a stream is cut off mid-message, you still receive that message's `message_stop` before the turn ends. The events that normally come before it are less dependable: `content_block_stop` and `message_delta` can both be missing on a cut message. Use `message_stop` as your end-of-message signal instead of either of those.

This guarantee holds from Claude Code v2.1.290, which is bundled in the TypeScript Agent SDK from v0.3.290 and the Python Agent SDK from v0.2.164. Before that version, a cut stream could end the turn with no `message_stop`.